**Is looping until the `404` clears a reasonable way to handle "project not found" when setting project tags?**

Only for a brand-new project. In the Claude Admin API for project tags (beta), a `404` on a request for one project or one tag key means that the API can't find it, and the thing to do is check the ID. A project created moments ago is the exception: requests for it can return `404` for a short time, so sending the request again is correct there. You have to write that retry yourself, because the SDK doesn't retry this error. For any other `404` on a project, don't retry. Have your code track whether the project was just created and resend only in that case.